To keep a sample conversation readable, the developer of a wine-pairing assistant on Claude Fable 5.2 shortened a long opaque string inside it by hand. Replaying the sample now returns a 400, and adding the option suggested for edited conversations makes no difference.

The message contains ``Invalid `signature` in `thinking` block`` but lacks the sentence "The block is bound to a different conversation." That missing sentence is the diagnosis. With it, the Claude API is reporting edited history: a changed system prompt, tool list or earlier message. Without it, the signature on the thinking block (reasoning the model returned earlier) has been tampered with, and the shortened string was that signature.

A tampered signature is always a 400. No value of `thinking.block_binding.prefix_mismatch_behavior` avoids it, `"drop_block"` included. The developer needs a sample whose `signature` is left exactly as Claude returned it.